**The What If the Lookout Built This plugin and its early-warning signal**

What If the Lookout Built This is a plugin in the Claude marketplace, listed at claude.com/marketplace/plugins/what-if-the-lookout-built-this. Its author is Lex from SigmaStudioz. The plugin includes a single skill, whose identifier is the plugin's name in lowercase with hyphens: `what-if-the-lookout-built-this`.

The marketplace listing states the plugin's purpose as finding "the early-warning signal before the damage lands." It also names the occasion for a review: when a user asks to have the Lookout take a look, the plugin gives what the listing calls a "plain-verdict review."

The first item in that review is the leading indicator, meaning a sign that shows up ahead of the outcome it points to. According to the listing, the review pairs the indicator with two further things:

- **Its lead time.** This is the interval between the moment the sign appears and the moment the damage arrives.
- **A trigger that reaches a named person.** A trigger is the condition that sets off the warning, and the listing specifies that the recipient is a person identified by name.

Taken together, these three parts describe what to watch, how far ahead the warning comes, and who hears about it. They are the part of the review that corresponds most directly to the plugin's stated aim of catching a signal before harm occurs.